The upgraded project's ID, created when a classic claude.ai project moves to the new projects experience, isn't linked to the classic ID by any field. For use with the project tag endpoints (beta), it can be copied from the upgraded project's claude.ai URL: it is the part after `/project/` and before any question mark. The spend CSV export, the Claude Enterprise Analytics API, and the Compliance API are other sources.